`streamingTransporter` accepts a PSR-18 HTTP client that is capable of streaming, and the Anthropic PHP SDK takes it as a request option. It is one of two remedies when Claude API stream events arrive all at once; the other is installing Guzzle so that the SDK discovers and configures it. This example supplies a Guzzle client explicitly:

```php
use Anthropic\RequestOptions;
use GuzzleHttp\Client as GuzzleClient;

$client = new Client(
    requestOptions: RequestOptions::with(streamingTransporter: new GuzzleClient(['stream' => true])),
);
```